# Design note: OAuth Client Credentials for an unattended MCP client

**Need.** Our Model Context Protocol (MCP) client runs as a scheduled job with no person present to log in. The official extension for this case is OAuth Client Credentials (`io.modelcontextprotocol/oauth-client-credentials`), which provides machine-to-machine auth without interactive user login.

**Where we look up status.** MCP has two auth extensions, this one and Enterprise-Managed Authorization (`io.modelcontextprotocol/enterprise-managed-authorization`). Their support is tracked separately from the core MCP authorization features. We therefore will not infer extension support from core authorization support. The latest implementation status comes from the extension's own specification and from the `ext-auth` repository, github.com/modelcontextprotocol/ext-auth.

**What we do first.** Adding any extension to a client begins with reviewing its specification, before anything is declared or built. For this work that means `ext-auth`. If we later add MCP Apps (`io.modelcontextprotocol/ui`, interactive HTML interfaces rendered inline in the conversation), the comparable place to start is `ext-apps`, github.com/modelcontextprotocol/ext-apps.

**How we advertise support.** Every request our client sends has `io.modelcontextprotocol/clientCapabilities` in its `_meta`. We will state our support in the `extensions` field of that object. The extension applies only to servers that declare it as well, so our declaration is half of the requirement.

**What we build.** After the declaration comes the implementation of the protocol requirements that the specification sets out.

**How it gets recorded.** The MCP Extension Support Matrix has a Client Credentials column. The community maintains the matrix, and the way to have our implementation listed is to submit a pull request that updates it. We will do that as the last step.